A data engineer named Wen has inherited a project from a colleague who moved teams. The handover note gives her an environment ID for the Claude API and little else, and she wants to see every job that belongs to that environment before she changes anything.

In the beta Environments API those jobs are called work items, and List Work Items returns the ones in a given environment. It is a GET request on the environment's `work` path:

```
GET /v1/environments/{environment_id}/work
```

Wen substitutes the ID from the handover note for `{environment_id}`; no work item ID is needed, since the request is for the list. When one entry needs a closer look, a separate endpoint, Get Work Item at `GET /v1/environments/{environment_id}/work/{work_id}`, retrieves detailed information about that specific item.